A command-line tool for a comic book archive has flags that users may skip, so each flag arrives in Rust as an `Option`. The author wraps every setter on the Claude request in an `if let Some(..)` block so that skipped flags never reach the API, and the function has become hard to read.

For nullable fields, meaning those that can hold `null`, Anthropic's Rust SDK (in beta) has a shorter route. Importing one name makes `.or_unset()` available on the `Option`:

```rust
use anthropic::OptionExt;
```

He calls `.or_unset()` on the optional value and passes the result to the nullable field's setter. When the value is `None`, the field is left out of the request, which is what a skipped flag should mean.

The same import provides `.or_null()`, which behaves differently: `None` is sent as `null`, and that often clears a stored value.